The README for `docket-watcher`, a Claude Managed Agent template in Anthropic's anthropics/claude-for-legal repository that monitors court dockets, warns that "a quiet docket is not a clean docket." It gives two reasons: clerks docket late, and minute entries sometimes arrive days after the event. When the agent finds "no new filings," that result is a statement about the feed it checked, not a statement about the case.